Imagine an integration on Opus 5.5 that truncates history and also drops media over a size cap, both of which break replayed reasoning on the Claude API. In a preserved-thinking migration, each of those causes receives a diff of its own, numbered 1 and 2 according to application order. To show what a diff accomplished, the report compares the proportion of conversations that broke before it with the proportion afterward, a measure named break share.